To have the Claude Code CLI installed in a devcontainer, edit the `devcontainer.json` file and add this block:

```json
"features": {
    "ghcr.io/anthropics/devcontainer-features/claude-code:1.0": {}
}
```

The entry points at `ghcr.io`, ends in the tag `1.0` and is followed by `{}`. What it refers to is the Claude Code CLI Dev Container Feature, whose code is kept in the anthropics/devcontainer-features repository on GitHub.